After a file goes missing from the bucket attached to a Claude-based warehouse training assistant, a developer lists suspects and puts the role ending in `-read` at the top.

That role can be ruled out, as it holds no write or delete permission. In the Terraform setup file for an Enterprise Frontier Safeguards (EFS) customer-held Amazon S3 bucket on Claude Platform, Anthropic reads retained data through the `read` role, whose policy is `anthropic-read`. It allows `s3:GetObject` and `s3:GetObjectVersion` on `slab/`, `media/` and `slab-manifest/`, along with the same folders under `safeguards-data/`. Listing with `s3:ListBucket` and `s3:ListBucketVersions` is limited to those prefixes by an `s3:prefix` condition. `kms:Decrypt` on the bucket's key works only through S3, enforced by `kms:ViaService`.

To see which role deletes objects in future, he can turn on CloudTrail data events for the bucket; lifecycle expiry is not recorded there.